A front-end developer at a language-tutoring startup wants a green or red dot beside each entry in the history of a scheduled agent. He searches the JSON for a status flag and finds none among the fields. In Claude Managed Agents (beta), the deployment runs returned by `GET /v1/deployment_runs` express the outcome through two fields, `session_id` and `error`, and exactly one of them is non-null in every run.

On success, `session_id` is populated and `error` is null. When session creation failed, `error` holds an object with a `type` and a `message`, and `session_id` is null. A failed run contains values like these:

```json
{
  "error": {
    "message": "message",
    "type": "environment_archived_error"
  },
  "session_id": null
}
```

His rule is a single check: red when `error` is non-null, green otherwise. No third state with both fields set or both null needs handling.